**Q: We're deploying the Claude Enterprise MCP tunnel with Docker Compose. I assumed verifying the release was a Helm thing that we could skip. Is that right?**

No. Verify the release before you deploy an MCP tunnel in Claude Enterprise, whichever deployment method you use. The verification step is the same on Helm and on Docker Compose, so your Compose deployment goes through exactly the step that a Kubernetes team using the Helm chart would. The order matters too: verification comes first and deployment comes after it.

What differs between the two methods is how you look up the release of an existing install. An install made with `helm` shows its chart version through `helm list -n mcp-tunnel`, while a Docker Compose deployment is identified by the image digests in the deployment directory's `.env` file.